**`BinaryAPIResponse` and `.read()`**

`BinaryAPIResponse` is the object that `client.files.download(file_id)` returns, and it has no `.content` attribute. The CLAUDE.md of the Skills cookbook in anthropics/claude-cookbooks says to get the file's bytes with `.read()`. Accessing `.content` raises `'BinaryAPIResponse' object has no attribute 'content'`. The correct way to save a download to a local `path` is:

```python
file_content = client.files.download(file_id)
with open(path, 'wb') as f:
    f.write(file_content.read())  # Use .read()
```